**Solution-mirror screening**

Solution-mirror screening checks every passing eval transcript for fetches of a benchmark's repo or its solution mirrors. It applies when the eval derives from a public benchmark and the Claude-powered agent under test has web or network tools. Under those conditions the answers are reachable through the internet, because public mirrors of a benchmark often include solutions. Blocking network egress to those locations is an additional measure worth considering.